**Q: I added a connector in Claude Enterprise. Claude can read that data now, right?**

Not necessarily. Adding the connector opens only one of three separate gates, and Claude can access the connector's data only when all three are open:

- **Organization gate:** the connector is available in your organization.
- **Role gate:** the role of the member's group includes the connector.
- **Member gate:** the member has connected their own account, authorizing Claude to act as them.

An Owner or Primary Owner sets the first two, and by default the member opens the third. One closed gate is enough to stop access, so when someone reports that a connector isn't working, check each of the three in turn.